DeepResearch Bench II rankings from Anthropic's November 3, 2026 measurement, taken over the 44 research tasks that every setting answered and the judge fully graded, run as follows:

1. Claude Fable 5.1 at `high` effort: 62.5%
2. Claude Fable 5.1 at `medium`: 62.1%
3. Claude Fable 5.1 at `low`: 60.2%
4. Claude Opus 5.5 at `medium`: 59.6%
5. Claude Fable 5.2 (pre-release) at `high`: 57.7%
6. Claude Sonnet 5.5 at `high`: 57.2%
7. Claude Fable 5.2 at `medium`: 55.0%
8. Claude Fable 5.2 at `low`: 54.5%

These scores are not comparable with the benchmark's leaderboard.